Concertgoers ask a ticketing agent built on Claude to find seats, and the agent calls search and pricing tools before replying. The developer's test script marks each reply right or wrong and logs nothing else. When a new prompt scores the same as the old one, he cannot tell whether the two behave differently.

The `/claude-api build-eval` workflow addresses this with side-channel metrics, which the eval's runner logs on every case in addition to output quality. The menu includes output length in words or tokens, tool-call count, latency and cost. For a tool-using agent like this one, those four numbers can show that two equally correct prompts differ in how many tools they call, how long they take and how much they write.

He chooses the ones that matter for the ticketing flow. They become `perf_fields` in `_state.json` and show as report columns.